A host can receive the model provider's credential, and hooks and MCP servers can run on it, before a person has sent any message. In third-party (3P) deployments of Claude Desktop, typing in a trusted folder is enough to allow Claude Code to start. This early start was introduced on 2026-12-24 in v20.3155.1 and applies to new Code sessions over SSH and in WSL.